Kofi leads a team moving 500 files to a new internal library. He started the job in Claude Code as a dynamic workflow, a script that runs many subagents (delegated Claude workers) and cross-checks their results. Before a stand-up he tried to estimate progress by counting changed files by hand, which told him little about how far along the overall plan was.

Claude Code has a command for exactly this check:

```text
/workflows
```

It lists dynamic workflow runs, both those still running and those that have completed. For each run it shows the current phase and how many agents have finished. Kofi can therefore report which phase the migration has reached and how many workers are done, and he can see from the same list whether an earlier audit run has completed.